The raw_data tab of the TRES Finance Ledger Reconciliation report is analyzed only if it is present. The tres-report-analyzer playbook for Claude Code then has Claude filter Slippage (T) and Slippage ($) for non-zero values and report their count and total. Claude also counts False entries in the Has Price? column, since missing pricing causes fiat check gaps, and looks for the same wallet, platform or asset recurring among failures.